**`runtimeClass.create` on EKS**

`runtimeClass.create` is the setting of the `cma-sandboxes` Helm chart that decides whether a release creates the Kubernetes RuntimeClass that Claude Managed Agents sandboxes run under. On EKS, when several releases share one settings file, the setting stays out of that file. The first release goes on creating the RuntimeClass. Each later release turns creation off on the command line with `--set runtimeClass.create=false`, both at its `helm install` and at every `helm upgrade` of that release.

```sh
helm install cma-second oci://us-docker.pkg.dev/anthropic-public-registry/sandboxes/charts/cma-sandboxes --version <version> --namespace cma-second -f cma-values.yaml --set runtimeClass.create=false --wait
```